**`client.beta.messages.create` and `client.beta.messages.countTokens`** are the beta Messages methods of the Anthropic TypeScript SDK. `create` calls POST /v1/messages and returns a `BetaMessage`. `countTokens` calls POST /v1/messages/count_tokens and returns `BetaMessageTokensCount`. The non-beta `client.messages` methods of the same names use identical paths, and their return types are `Message` and `MessageTokensCount`, without the `Beta` prefix.

```ts
client.beta.messages.create({ ...params })      // -> BetaMessage
client.beta.messages.countTokens({ ...params }) // -> BetaMessageTokensCount
```